Letting Claude Code edit files and run `cp`, `mv`, `rm`, `sed`, `mkdir` or `touch` inside the working directory without an approval each time is the job of Accept Edits mode. The automatic approval covers file edits plus a fixed list of filesystem Bash commands. When Claude Code runs on the user's own computer, an out-of-scope path, or any other Bash command that isn't read-only, continues to bring up a prompt.